To find out how long an offer to restore usage in Claude stays valid, open Settings > Usage, where the expiry date appears if the offer has one. The listed day and time are the deadline, and an offer left unused at that point expires. These offers go occasionally to eligible plans under the name limit resets.